Mei-Lin is a financial analyst who sketched a hiring budget with Claude's help. The budget has grown, and she now needs spreadsheet functions beyond what the sheet inside Claude offers.

That limit is one Anthropic stated openly. When Claude Sheets launched in beta on November 10, 2026, Anthropic wrote: "The spreadsheet functions are simple for now." Claude Sheets could build tabs, formulas, formatting and drop-downs, but it was not presented as covering everything Excel does.

Anthropic gave routes for people who need all of Excel. Mei-Lin can export her sheet from Claude Sheets to .xlsx, or she can export it to CSV. She can also use Claude for Excel. The remark about simple functions describes the beta as it stood at its launch.